After revising his company's invoice-handling agent, a QA analyst wants to review only the sessions that used version 1 of it. He sends just the version number in his request, and the filter has no effect.

On the Claude API's List Sessions endpoint (`GET /v1/sessions`, Managed Agents beta), the two agent filters work as a pair. `agent_id` narrows the list to sessions created with that agent ID and works alone. `agent_version`, an int32 number, filters by agent version, but it only applies when `agent_id` is also set. His request lacked the ID, so the version filter did not apply. Sending both fixes it:

```bash
curl "https://api.anthropic.com/v1/sessions?agent_id=agent_011CZkYpogX7uDKUyvBTophP&agent_version=1" \
    -H 'anthropic-version: 2026-10-21' \
    -H 'anthropic-beta: managed-agents-2026-04-01' \
    -H "Authorization: Bearer $ANTHROPIC_API_KEY"
```

To see that agent's sessions without narrowing by version, he removes `agent_version` and keeps `agent_id`.